Which terms govern a person's use of Claude depends on who they are and where they use it. A student over 18 is covered by the Consumer Terms of Service, and so is a teacher using Claude for something outside their job as an educator. A teacher working within an organization their district set up is covered by the K-12 terms the district agreed to. Those K-12 terms belong to Claude for Teachers, which is limited to educators and offers no accounts for students.